# `ant` CLI or SDK worker: which one fits your memory settings?

Both the `ant` CLI (1.33.0 or later) and `EnvironmentWorker` from the Python, TypeScript or Go SDK can mount memory stores for Claude Managed Agents (beta) sessions in self-hosted sandboxes. Only `EnvironmentWorker` is configurable. The CLI worker always uses a 15-second sync interval and has deletions enabled, meaning that files the agent deletes locally can be deleted from the store.

**The CLI is enough** when both defaults suit you.

**Pick an SDK worker if you need a different interval.** The interval is the shortest allowed gap between two syncs, with 5 seconds as the floor. It does not schedule anything. The worker looks at it after each call to a tool that runs in the sandbox, such as `bash`, `read` or a custom tool, whether or not that call touches a memory. Names and units vary by language:

| SDK | Option | Ten seconds |
| --- | --- | --- |
| Python | `memory_sync_interval` | `10` |
| TypeScript | `memorySyncIntervalMs` | `10_000` |
| Go | `MemorySyncInterval` | `10 * time.Second` |

**Pick an SDK worker if you want to preview deletions.** Setting `memory_sync_deletions` to `"log_only"` in Python (`memorySyncDeletions` in TypeScript, or `MemorySyncDeletions` with `environments.MemorySyncDeletionsLogOnly` in Go) applies the checks of enabled mode and logs the would-be deletions without carrying them out. That log shows what your workers would remove before you rely on enabled mode.

Both options are supplied where the worker is constructed. This holds for an always-on process and equally for a worker built inside a webhook handler.